Lukas leads operations at a game studio whose Claude API organization has several workspaces. He has given the localization workspace its own input-token cap, and a producer asks whether that team is now free of the studio-wide ceiling.

It is not. In the Claude API, a workspace limit of type `input_tokens_per_minute` or `input_tokens_per_minute_cache_aware` applies alongside the organization's limit, not in place of it. The localization team's requests remain subject to both limits.

This holds for either type, although the two count differently: `input_tokens_per_minute` includes cache reads in its count of input tokens, and `input_tokens_per_minute_cache_aware` does not. Lukas can check the limits on the localization workspace with List Workspace Rate Limits:

```
GET /v1/organizations/workspaces/{workspace_id}/rate_limits
```